# Reference: the known skills listed in `tres-request-skill-update`

TRES Finance (tres.finance) publishes an official Claude Code plugin for blockchain accounting workflows, ledger management and transaction analysis, found at `tres-finance-plugin` in anthropics/claude-plugins-community on GitHub. Its feedback skill, `tres-request-skill-update`, carries a table of 17 known skills in Step 2, the step where Claude identifies which skill a piece of feedback concerns. A maintainer note says to update the table when new skills are added to the plugin. The entries are:

| Skill | Purpose |
|---|---|
| `tres-asc845-swap-reprice-skill` | ASC 845 swap repricing to zero clearing account residuals |
| `tres-explorer-tx-to-ledger` | Adds an explorer transaction to the TRES ledger |
| `tres-tx-story` | Transaction flow diagram and explanation |
| `tres-recon-gaps` | Reconciliation gap resolution |
| `tres-asset-balance-validation` | Balance validation against DeBank |
| `tres-report-analyzer` | Analyzes TRES report XLSX exports |
| `tres-report-advisor` | Recommends the right TRES report |
| `tres-invoice-bill-matching` | Matches transactions to ERP invoices and bills |
| `tres-export-3rd-party-contacts` | Exports unidentified counterparties to XLSX |
| `tres-import-contacts` | Imports contacts from CSV/XLSX |
| `tres-cost-basis` | Cost basis calculation, strategy, issues, reevaluations, exports |
| `tres-rollup-rules` | Sub-transaction rollup rules (aggregating transactions) |
| `tres-onboarding` | Full entity onboarding, orchestrating sub-skills |
| `tres-settings-management` | Org and platform settings |
| `tres-wallets-upload` | Wallet onboarding |
| `tres-upload-tx-header-validation` | Bulk transaction CSV header naming validation |
| `tres-request-skill-update` | The feedback skill itself |

The count of 17 therefore includes the feedback skill, which appears as the last row.